**Two teams at our company apparently picked the same plugin name, and the second team's upload was rejected. How do we find out who got there first?**

The rejection from the Claude Enterprise Plugins API is a 409 whose `error.details.error_code` is `plugin_name_taken`, meaning the marketplace already holds that name. Take the ID in `error.details.plugin_id`, fetch that plugin, and read `created_by`:

```
GET /v1/organizations/plugins/{plugin_id}
```

A `null` in `created_by` means that no creator is recorded. The holder may be someone else's work, so the second team should upload versions to it only if it is the plugin they intended to update. If it isn't, or if the error carries no `plugin_id` at all, they should upload under a different name.